**When consumer chats and coding sessions may be used to improve Claude**

A person on Claude Free, Pro, or Max decides whether Anthropic may use their chats and coding sessions to improve Claude, and the same choice covers Claude Code sessions run with one of those accounts. The use depends on the person choosing to allow it. Anthropic set this out under the heading Model Training in Privacy Policy changes that took effect on October 8, 2025, after first being dated September 28, 2025.